The **Encryption key** setting on the Claude Console's Data retention page attaches a customer-managed encryption key (CMEK) to a Claude Platform workspace. Pick the workspace from the dropdown menu at the top of the page, select the key under **Encryption key**, and click **Save**. Next, select the checkbox confirming that you have read the CMEK documentation and click **Confirm**. The Console responds with **Workspace settings updated.** The attachment is permanent.